`client.beta().organization().claude_tag().bundles()` in the Anthropic Rust SDK leads to five sub-resources of a Claude Tag bundle: `plugins()`, `repositories()`, `credentials()`, `domains()` and `targets()`. Like the rest of the Claude Tag organization resources, they are beta. Each one maps to endpoints under `/v1/organizations/claude_tag/bundles/{bundle_id}/`, followed by a path segment with the same name as the accessor.

```rust
client.beta().organization().claude_tag().bundles().plugins()
client.beta().organization().claude_tag().bundles().repositories()
client.beta().organization().claude_tag().bundles().credentials()
client.beta().organization().claude_tag().bundles().domains()
client.beta().organization().claude_tag().bundles().targets()
```